**Skip the transcript fetch when `updated_at` is unchanged?**

*Seems like an easy optimization for my Compliance API remote session poller (Claude Enterprise, `order_by=updated_at`).*

Don't skip it. When the poll returns a session, fetch its transcript again even if `updated_at` matches what you stored, then deduplicate the messages on `id`.

Repeats are normal. Overlapping runs return a session more than once, and a single run can too if the session is active while you page. Deduplicate sessions on `id` and keep the latest entry.

For paging, pass each `next_page` value back as `page`, send the same parameters on every page, and continue until `next_page` is `null`. The list follows new activity and ends when it reaches the present.